**Which of Anthropic's tools hit Claude API version 2026-10-21 at 2.0.0?** I keep seeing that number and can't tell if it applies to everything.

**Answer:** It applies to four of them. Version 2.0.0 is the first to use `2026-10-21` for:

- the Python `anthropic` package
- the Ruby `anthropic` gem
- the Go SDK, whose module path becomes `github.com/anthropics/anthropic-sdk-go/v2`
- the `ant` CLI, Anthropic's command-line tool

Don't carry the number over to other languages, since TypeScript, PHP, Java and C# adopt this API version at different release numbers. Also hold back the SDK upgrade for any code that calls a model numbered 4.6 or lower on Amazon Bedrock, where `2026-10-21` works only with Claude 4.7 and later models.